After finishing a kitchen renovation estimate, Rob, a contractor on the Max plan, likes to clear away everything connected to the job. Claude had read two supplier quotes from a folder on his laptop during a Cowork task, and he wondered whether there was a separate place to remove the versions that went to the cloud.

Those versions exist because a Cowork task that needs a file in the cloud has Claude fetch a copy of that single file from a connected folder. On Pro, Max, and Ultra plans, deleting the session deletes those fetched copies too, in line with Anthropic's data retention practices. For Rob, deleting the session that produced the estimate is the step that removes them.

This behavior is stated for those three plans. His folders themselves stay on his computer.